Omar set things up so that only engineers at his fintech startup would get the coding agent. A week later he notices that several people in sales can still open it, although their group was never granted access.

Claude Enterprise does support this kind of gating. Groups can restrict high-intensity surfaces so that, for example, only the "Engineering" group can access Claude Code while other users see Chat and Claude Cowork only. Access is granted by the custom roles that an admin assigns to each group.

There is a condition that would explain Omar's symptom. Those custom roles take effect only for members whose organization role is set to Custom. Anyone left on the built-in User role keeps everything that is enabled org-wide. Omar should check the salespeople's organization role and change it from User to Custom, so that their group's custom role determines what they can reach.